After a cleanup command wiped a folder of fixtures, Marco pinned a note in the team chat asking everyone to watch shell commands closely. He would rather have a script inspect each one automatically. In Claude Code this is a `PreToolUse` hook: a command that runs before a tool call and can block it. Declared in the team's `.claude/settings.json` and committed, it reaches everyone who clones the repository:

```json
{
  "hooks": {
    "PreToolUse": [
      {
        "matcher": "Bash",
        "hooks": [
          {
            "type": "command",
            "command": "\"${CLAUDE_PROJECT_DIR}\"/.claude/hooks/block-rm.sh"
          }
        ]
      }
    ]
  }
}
```

The `Bash` matcher makes the hook run ahead of every Bash tool call. The command points to `.claude/hooks/block-rm.sh`, a script that lives in the repository, so Marco writes it and commits it next to the settings file.